At the end of each showing of his team's booking tool, a product manager in the travel business asks the room for reactions. He gets silence, or suggestions that come far too late to use. The stakeholder-update skill in Anthropic's product-management plugin has three tips for collecting feedback at a stakeholder review or demo, the meeting where a team shows what it built.

The first is to frame the request: "What feedback do you have on X?" is better than "Any thoughts?" He might put the checkout flow in place of X. The second is to capture feedback visibly and commit to addressing it, or to explain why it will not be addressed. The third is to set expectations about what kind of feedback is actionable at this stage.